**A revert for responsiveness in Claude Code 2.0.61**

Responsiveness issues led Anthropic to pull back a VSCode feature in Claude Code 2.0.61. What was reverted had arrived in the release just before, 2.0.60, and it let more than one terminal client be connected to the IDE server at the same time. The changelog's name for the feature is VSCode support for multiple terminal clients.